The output check in a Claude API cost profile has two parts: the value assigned to the `max_tokens` request parameter and the length of the responses that are visible to the reader. Together they size output spend. Visible length does not cover everything billed as output, because a model whose default runs thinking adds hidden output tokens when `thinking` and `effort` are omitted. That case is handled under the separate model-and-effort check.